Freeing human agents for more complex issues and above-and-beyond service is the aim when AI takes over the repetitive, often tedious parts of customer support. One proponent of this division of labor likened the resulting service to the early days of Monzo, where he had previously been. The comparison, quoted in an Anthropic case study, comes from Dimitri Masin of Gradient Labs.